**Q: My admin says I can now charge my Claude Code work to either the platform team or the data team. I'm new to this gateway thing. How do I actually choose?**

You choose when you start the session, by passing the model id that belongs to the team the work is for. In Claude apps gateway, each team has its own model id tied to its Bedrock application inference profile, and your pair group's policy allows both. For data team work:

```bash
claude --model data-claude-opus-4-8
```

For platform team work, pass `--model platform-claude-opus-4-8` instead; your admin can confirm the exact ids. Always include the flag, because a session started without it runs the default model, which the gateway refuses for developers pinned to team ids.